**For a Zoom Video SDK Linux bot, I assume I need to point the library path at the SDK folder before running the binary. Correct?**

Correct. The Zoom plugin's video-sdk/linux skill appends the SDK library folder, `../src/lib/zoom_video_sdk`, to the `LD_LIBRARY_PATH` environment variable before it launches the bot. The build comes first: `cmake -B build` generates the build directory, and `make` runs inside it. After that, the bot is started from the bin directory. The full sequence is:

```bash
cmake -B build
cd build && make

# Run from bin directory
cd bin
export LD_LIBRARY_PATH=$LD_LIBRARY_PATH:../src/lib/zoom_video_sdk
./ZoomVideoSDKBot
```

`ZoomVideoSDKBot` is the project name in the skill's CMake template, which also uses it as the executable name.